**Pairing `web_search` with `mcp_servers`**

`mcp_servers` and the `web_search` slug work together in the Claude for M365 add-ins. Listing `web_search` in the `disabled_features` configuration key removes the built-in search, which Anthropic's search provider serves. The `mcp_servers` key then attaches the organization's own search tool from a server inside its network. With the built-in search disabled, the model uses the tool that the admin provides, and search queries stay on infrastructure the organization controls.